**I've used AI for years and I always check the final output. Does that cover the evaluation part of the AI Fluency Framework?**

It covers only part of it. The evaluation competency is called Discernment, one of the four Ds of the AI Fluency Framework taught in Claude Academy's AI Fluency for Students course. Discernment means critical evaluation carried out at all three levels: product, process and performance. Checking the final output alone doesn't reach all three, since the framework also asks for a critical look at process and performance. These levels match the three aspects of Description, the competency that deals with communicating with an AI.